The structure of the work, and not the intelligence of the model, is what sets the ceiling, in Rakuten's view. The company names the way work is organized as the limiting factor and places model intelligence outside that role. Rakuten puts this position forward in the description of its Code with Claude session on "AI-nization," its term for driving AI adoption across the company, where explaining the reason for the claim is one of the stated topics.